**Missing download chips in the assistant-ui Managed Agents quickstart**

Upload chips can appear without download chips in the assistant-ui spreadsheet analyst quickstart for Claude Managed Agents, even after the analyst has written files to `/mnt/session/outputs/`. The call meant to list those deliverables can fail with `400 unknown field scope_id`, and `session-files.ts` catches that failure. Because the route and its membership check were written to the documented shape, the chips light up on the day the organization gains the feature. The call is shown below, and the cause is its `scope_id` parameter, a newer addition that not every organization has yet.

```
files.list({ scope_id })
```